**Q: We already run a logging proxy for outbound API traffic. Can I use it to see what my Claude Agent SDK agent really sends, including the context Claude Code slips in?**

Yes. Point `ANTHROPIC_BASE_URL` at your proxy and make sure it logs request bodies. The requests Claude Code sends for the session then pass through a gateway you control, where you can read them.

Those bodies include system reminders, the messages Claude Code adds to the conversation to give Claude context such as CLAUDE.md files or hook output. The SDK's own message stream doesn't carry them. Teams without a proxy can use raw request logging instead: setting `OTEL_LOG_RAW_API_BODIES` to `file:<dir>` makes Claude Code write each request body to that directory.